A warehouse developer, Tomasz, has his Python script fetching stock counts from an MCP (Model Context Protocol) server, but he isn't sure how to hand those counts back to Claude so it knows which request each one answers.

The Messages API takes them as `tool_result` blocks. In the Python client of the MCP client tutorial (2026-07-28 version, Python MCP SDK 2.4.0 or higher), every call that returns a result becomes one block, tied to Claude's request by `tool_use_id`:

```python
tool_results.append(
    {
        "type": "tool_result",
        "tool_use_id": tool_use.id,
        "content": tool_result_content(result),
        "is_error": bool(result.is_error),
    }
)
```

`tool_result_content` is the client's own helper that converts MCP content blocks into Messages API ones, since the two formats differ. Once all calls of the turn have run, two messages join the history, assistant first:

```python
self.messages.append({"role": "assistant", "content": response.content})
self.messages.append({"role": "user", "content": tool_results})
```